Financial advisors and their teams who want Claude to work with a client's estate plan, tax returns and other documents can add a plugin made for estate planning. It appears among the plugins in the Claude marketplace on claude.com, where it is listed under the name Wealth.com and is described as bringing estate-planning intelligence into Claude.